"A change without a score is an opinion" explains why Claude sometimes stops without modifying a multi-agent system at all. Scoring is impossible when there is no way to run a test request outside production, and grading is impossible when no one can define a correct result for the common requests. Anthropic's single-agent-loop-kit covers both cases in its Baseline step: Claude states the problem plainly, puts it at the top of `PLAN.md` as the blocker, keeps the audit to a reading of the code and changes nothing.